# Reference: keys and tokens around the QuickDesign CLI

Several credentials appear in the workflow of the QuickDesign CLI (`@quickdesign/cli`), each with a separate job.

**`QUICKDESIGN_SUPABASE_ANON_KEY`** is required by the `design` commands, which bypass the usual API and go straight to PostgREST with the user JWT and RLS (row-level security). Those commands are `list` (newest first, filtered or paged with `--limit`, `--offset`, `--category`, `--assets-only` and `--archived`), `get <id>`, `download <id> -o <path>` and `delete <id>`. Deletion is soft: the design gets `isArchived = true`. A production default for the key ships in the binary.

**`QUICKDESIGN_TOKEN`** holds a local Supabase JWT during development. A developer clones `https://github.com/ottasilver/quickdesign-cli`, runs `npm install`, `npm run build` and `npm link` to get `quickdesign` onto PATH, and then targets a local BFF (the QuickDesign backend):

```bash
export QUICKDESIGN_BASE_URL=http://localhost:3001
export QUICKDESIGN_TOKEN="<your local supabase jwt>"
quickdesign whoami
```

**`NPM_TOKEN`** is a GitHub secret that maintainers add to the repository once. Its value is a granular npm access token scoped to `@quickdesign`, with read+write access and bypass-2FA.

That secret is the setup for automated publishing. The GitHub Actions workflow `.github/workflows/publish.yml` runs `npm publish` when a tag is pushed to `main`. A maintainer bumps the version with `npm version patch` (or `minor` or `major`) and pushes with `git push --follow-tags`; `gh workflow run publish.yml -f dry_run=true` rehearses it as a dry run. A tag that disagrees with `package.json#version` is caught before publishing, and the workflow fails loudly.